Which of a vendor's customers may use zero data retention (ZDR) on Covered Models is decided by Anthropic's approval, in the Claude Platform path where those end customers apply to Anthropic themselves. The approval selects customers, while ZDR itself comes from two things on the vendor's side. ZDR reaches the covered models through the Platform Zero Data Retention terms, and what those terms extend is the vendor's Legacy ZDR arrangement.